# Troubleshooting Claude for M365 deployments on third-party platforms

These entries apply to the Claude for M365 Office add-ins deployed with the `claude-for-msft-365-install` plugin through an LLM gateway, Amazon Bedrock, Google Cloud Vertex AI or Microsoft Foundry.

**Symptom: the connection fails, the add-in does not appear, config is stale after a manifest update, or sign-in or admin consent loops.**
Run this inside Claude:

```
/claude-for-msft-365-install:debug
```

The command works from the symptom you describe and explains how each connection path operates. If the user reached the connection-failed screen, have them use "Copy error details" and paste the result, which the command can read. Most third-party platform questions can be resolved this way without escalating.

**Symptom: an Outlook user sees "Your admin needs to grant you access".**
An unassigned user gets this message when assignment is required on Anthropic's Microsoft Entra application. Admins turn that setting on to limit the Bedrock role, but it governs every sign-in through the application, including per-user configuration, a bootstrap endpoint and Claude for Outlook's mailbox features. All of those users need to be assigned, and this should be done before the setting is enabled.

**Situation: the fix involves another deployment.**
Check the plugin version first. Compare the output of `claude plugin list` with the latest published version, and update if yours is older:

```bash
claude plugin update claude-for-msft-365-install@claude-for-financial-services
```

**Situation: the user's device will be rebuilt.**
Run `/claude-for-msft-365-install:export-data` beforehand. It takes a read-only copy of the user's chat history, skills, connector registrations and settings.